"I built an entire music tech company with Claude", a Code with Claude session, says in its description that Claude was used across five areas at a zero-employee music tech company in Estonia. Three are programming languages: C++, Swift and Elixir. The fourth is PCB design, the layout of printed circuit boards. The fifth is go-to-market work, the business side of bringing products to customers. The description does not name a Claude model version.